The `virtual-agent/android` skill in the partner-built Zoom plugin for Claude chains to two other skills. For product-level patterns it points to the parent virtual-agent skill at `../SKILL.md`. For Contact Center mobile scope it points to the `contact-center/android` skill at `../../contact-center/android/SKILL.md`. The Android skill itself covers integrating Zoom Virtual Agent through a WebView.